**Returning a redacted advisor result unchanged**

An application that carries an earlier redacted advisor result into a new request to Claude's beta Messages API has to copy one string without altering it. The string is opaque, it originates in a prior response, and verbatim round-tripping is mandatory, so trimming or rewriting it is not allowed. It lives in an object of type `advisor_redacted_result`, nested as the `content` of an `advisor_tool_result` block, under the field name `encrypted_content`.